**Automated tests plus physician review**

Can a language model pull structured clinical information accurately from complex source data, limit failure modes such as hallucinations, and cite the underlying records in a traceable way? Those questions are put to multiple large language models on a continuous basis, using automated testing together with structured review by practicing physicians. The benchmarking process is internal to Qualified Health, the healthcare AI platform profiled in an Anthropic customer case study.